Lowercasing and trimming an end customer's email address before hashing it in one service, while hashing it untouched in another, can produce values that don't match. That defeats the purpose of the hashes on Claude API user profiles, which is to show Anthropic when several of your user profiles share an email address or a name. You pick the function and run it yourself, so keep it and your handling of case and whitespace the same everywhere you set `name_hash` and `email_hash`.